`keyword-metrics-methodology` is a skill included in the Keyword Research Skills plugin, made by Automations.app and listed in the Claude marketplace. It reconciles five things, according to the listing: keyword volume, CPC (cost per click), difficulty, first-party performance and forecast methodology. The skill does this without mixing incompatible definitions.